**Is there one API call that shows every plugin in our Claude Enterprise organization?**

Yes. The List Plugins endpoint of the Claude API, `GET /v1/organizations/plugins`, returns the Plugins created under your organization, ordered newest first. It draws from two kinds of places: the plugin marketplaces that the organization owns and the personal plugin marketplaces that belong to individual members. An unfiltered call covers both, and results come back in pages.

The endpoint belongs to the Plugins API, which only Claude Enterprise organizations can use. Claude Platform (Claude Console) organizations and organizations with HIPAA readiness enabled don't have access to it.